If the in-conversation preview of a tool result in Claude Code reports that the saved file was truncated, the notice is tied to a size limit of 1 GB. Both the limit and the truncation notice came with version 2.1.265, which introduced a cap on tool results that are saved to disk.